**Three Failures Compared: API Errors, Processor Outages and Missing Events**

Among the fallbacks in the Zoom plugin's high-volume meeting pattern are three that answer different kinds of failure. The plugin is a partner-built Claude plugin in Anthropic's knowledge-work-plugins repository.

| Failure | Fallback in the pattern |
|---|---|
| The Zoom REST API returns `429` or `5xx` | Retry with jitter, then queue for delayed retry |
| The webhook processor has an outage | Accept only after the queue write, and use DLQ replay |
| Lifecycle events are missing | A scheduled reconciliation poller repairs the projection |

The first row concerns an outbound call. It has two stages in a fixed order: retries with jitter (randomized timing between attempts) come first, and the request then goes to a queue to be tried again later.

The second row concerns inbound events while the processor is down. A webhook is not accepted until the queue holds it, and replay from the dead-letter queue (DLQ), where failed messages are kept, is the second measure.

The third row differs because the events themselves are absent. Here the projection, the meeting state built from events, is repaired by a poller that runs on a schedule. This follows a core rule of the pattern: when event delivery is late or incomplete, state is reconciled from the Zoom REST API.

The plugin recommends the overall pattern when missed webhook events are unacceptable, when event processing has to be durable, when several workers or services create meetings concurrently, or when Zoom or network instability calls for a degraded-but-safe mode.